After years on a company's payroll, Priya has just started her own bookkeeping practice and signed her first two clients. Browsing the Claude marketplace, she finds a plugin that would bring client books into Claude, but it is tied to an Intuit product she has never signed up for. She wonders whether the lack of an account rules her out, or whether she has to pay before beginning.

The plugin is Intuit Accountant Suite, and its listing answers her directly: "Don't have an Intuit Accountant Suite account? Create a free account to get started." Her first step is therefore to create that free account. The plugin is described as bringing client books and firm permissions into Claude, where users can switch between clients in one conversation, reconcile accounts and run reports such as the P&L (profit and loss) and balance sheet.